**Zoom Video SDK Linux error codes 3001 to 3011**

A code between 3001 and 3011 from the Zoom Video SDK for Linux is a session error. In order, 3001 is `Session_Join_Failed`, 3002 `Session_No_Rights`, 3003 `Session_Already_In_Progress` and 3004 `Session_Dont_Support_SessionType`. Next, 3005 is `Session_Reconnecting`, 3006 `Session_Disconnecting` and 3007 `Session_Not_Started`. The last four are 3008 `Session_Need_Password`, 3009 `Session_Password_Wrong`, 3010 `Session_Remote_DB_Error` and 3011 `Session_Invalid_Param`. The Zoom plugin's reference (anthropics/knowledge-work-plugins) labels this group "Session errors (3000+)" and prefixes each name with `ZoomVideoSDKErrors_` in the enum `ZoomVideoSDKErrors`.

```cpp
ZoomVideoSDKErrors_Session_Join_Failed = 3001,
```